**Our usage shows fresh cache writes partway through agent runs, right around when old tool output gets dropped. Are the two connected?**

They are. Tool result clearing, the `clear_tool_uses_20250919` strategy of Claude API context editing (beta header `context-management-2025-06-27`), removes the oldest tool results once the context passes your threshold. Whenever it clears content, the cached prompt prefixes are invalidated, so you pay prompt cache write costs for that clearing. This happens each time content is cleared, not only the first time. The cost does not repeat on every call, though: the requests that follow can reuse the newly cached prefix. To make each invalidation worth paying for, clear enough tokens at once, which the strategy's `clear_at_least` parameter lets you ensure.